Debugging a factory robot's motion script takes an agent many turns, and the developer wants the model to carry its earlier reasoning from one turn to the next. Calls from the self-hosted Claude Managed Agents server pass through a company relay that strips headers and fields it doesn't recognize.

Models keep their earlier thinking through a model gateway when the gateway forwards two things in Claude API requests: the whole `anthropic-beta` header and the `thinking.block_binding` request field.

This relay uses `inference.provider: gateway` with `format: anthropic-messages`, which takes two steps in a fixed order. First, the developer confirms that the gateway forwards both items, because turns can fail if it doesn't. Second, the developer turns the setting on in the server's settings file and restarts the servers:

```yaml
inference:
  thinking_binding: true
```